**Q: No tolerance anywhere for this feature. Will ncr-writeup fill in a typical value?**

No. When a requirement cannot be found, the ncr-writeup skill in Anthropic's Claude for Manufacturing plugin tells Claude never to invent one. Claude instead sets this flag:

```
requirement_not_locatable: true
```

It also leaves `requirement_cited` null and flags the nonconformance report (NCR) as blocking. The skill takes its reasoning from the plugin's shared file `absent-is-not-zero.md`: a plausible-looking tolerance that nobody can trace is worse than an admitted gap, because it will be believed and then defended to a customer. The skill notes that missing requirements happen most on exactly the parts where it matters.